A support team manager asks her developer for a Zoom chatbot command that lists a person's chat channels. The developer sees that the command arrives at one client while the channel lookup belongs to another.

The Zoom Rivet multi-client example, in the Zoom plugin's rivet-sdk skill in Anthropic's knowledge-work-plugins repository, bridges them in its `channels` slash command. The handler on `chatbotClient` (a `ChatbotClient`) calls `teamchatClient` (a `TeamChatClient`) directly:

```javascript
chatbotClient.webEventConsumer.onSlashCommand("channels", async ({ say, payload }) => {
  const result = await teamchatClient.endpoints.chatChannels.listUsersChannels({
    path: { userId: payload.userId },
  });

  const names = (result.data?.channels || []).map((x) => x.name).join(", ");
  await say(`Channels: ${names || "none"}`);
});
```

The user ID comes from `payload.userId`. The expression `result.data?.channels || []` falls back to an empty array when no channels come back. The names are joined with commas and sent through `say`, the reply function, and an empty list produces "Channels: none".